The diligence-issue-extraction skill in Anthropic's corporate-legal plugin (claude-for-legal repository) tells Claude to tag every legal citation with its origin. Citations from a legal research connector get `[Westlaw]`, `[CourtListener]` or the MCP tool name. Others get `[web search — verify]`, `[model knowledge — verify]`, or `[user provided]` when they come from the virtual data room (VDR), deal-team memos or outside-counsel feedback. Document citations such as a VDR path, Bates number or filename keep their native reference. According to the skill, `verify` citations carry higher fabrication risk and should be checked first, and tags must never be stripped or collapsed.